Every click in a QA tester's new agent lands off target in the same direction. She shrinks each capture to 1280x720 before sending it to Claude, then passes the returned position straight to the mouse on her larger display. The missing step is converting the position back. Claude returns click coordinates in the display space of the resized screenshot, and Anthropic's May 13, 2026 article "Best practices for computer and browser use with Claude" provides the `scale_coordinates` helper to map them to native screen space. Each coordinate is multiplied by the ratio of screen size to display size and truncated to an integer. The article warns that forgetting to scale leaves every click consistently offset.

```python
def scale_coordinates(api_x: int, api_y: int, display_w: int, display_h: int,
                      screen_w: int, screen_h: int) -> tuple[int, int]:
    screen_x = int(api_x * (screen_w / display_w))
    screen_y = int(api_y * (screen_h / display_h))
    return screen_x, screen_y
```